`memory_store_id` is the path parameter of the beta Update a Memory Store endpoint for Claude Managed Agents on Amazon Bedrock. It is a string holding the ID of the memory store (a named container for agent memories) that the request changes, and the ID has the form `memstore_...`. If the ID points to an archived store, the request fails with HTTP status 400.

```
POST /anthropic/v1/memory_stores/memstore_01Wf3kQ8tZxB2mVr7HcJ4aNd
```